**Q: A colleague told me thesis-tracker can hand back a Word doc I could bring to risk committee. True?**

Your colleague is right. The output of the thesis-tracker skill, from the equity-research plugin in Anthropic's anthropics/financial-services repository, is a thesis summary formatted as concise markdown or a Word document. The skill names three settings the summary should suit: morning meeting discussion, portfolio review and risk committee presentation.

The summary contains the scorecard (the table showing the status and trend of each supporting pillar), recent updates and the current conviction level. Check it before presenting: Anthropic describes the repository's outputs as draft analyst work product for review by a qualified professional and says users are responsible for verifying them.